**Cover, caption and accessibility: three Reels skills compared**

The Claude marketplace plugin Instagram Reels Skills - Automations.app includes three skills that all touch the text a viewer reads. They differ in what they do, what they work on and what standard the result must meet, as the plugin's listing describes them.

| Skill | Action | Works on | Standard |
|---|---|---|---|
| `reels-cover-frame` | Plans | The Reel cover and its text hierarchy | Truthful, readable, and able to survive current feed/profile preview cropping |
| `reels-caption-cta` | Drafts | Captions, discovery context and a next action | Authentic captions, relevant context, and one feasible action consistent with the actual video |
| `reels-accessible-audio-text` | Reviews | Captions, overlays, narration, sound mix and rights | Understandable on small screens and with sound muted |

The cover skill is concerned with how a Reel appears in previews. Text hierarchy means the order of prominence among the words on the cover, and the plan is meant to stay readable after the feed or the profile crops the image.

The caption skill writes new text. It limits the call to action (the CTA in its name) to a single step, which must be feasible and must agree with what the video really shows.

Of the three, the accessibility skill is the one described as a review. Its scope extends past text to narration, the sound mix and rights, and its aim is a Reel that a person can still follow on a small display or without audio.